**I use Claude Code with Amazon Bedrock, so I figured the corporate certificate setup only mattered for model calls. Could it also affect the setup wizard and SSO credentials?**

Yes. On Amazon Bedrock, Claude Code makes its own requests to AWS in addition to asking the model for responses, and those requests rely on the same certificate configuration as its API requests. Examples include the STS and SSO role-credential calls, model discovery, and the checks that the setup wizard runs.

So if you are behind a TLS-inspecting proxy or a private certificate authority and the error message says to set `NODE_EXTRA_CA_CERTS`, export your organization's CA bundle and set `NODE_EXTRA_CA_CERTS=/path/to/ca-bundle.pem`. Don't use `NODE_TLS_REJECT_UNAUTHORIZED=0`, since it disables certificate validation entirely.